"Scale coding impact, not overhead" is a heading on Anthropic's coding solutions page (claude.com/solutions/coding). Beneath it, Anthropic lists four ways teams can use Claude. They can write, test and debug complex software. They can analyze codebases via GitHub integration, with what Anthropic calls "expert-level reasoning." Development tasks can be delegated through computer use. Finally, Anthropic says teams can fast-track smarter engineering decisions in a shared workspace.